A logistics company already has an embedding index of its 2,000 internal functions. Dispatchers phrase requests loosely, such as "the truck is running behind", and the developer wants Claude to find functions by meaning through that index instead of receiving every definition up front.

The Claude API supports this as custom, client-side tool search. Its built-in tool search tool has two variants, regex and BM25. For methods these don't provide, such as embeddings or semantic search, the developer defines a custom search tool and runs the retrieval in the application.

When Claude calls that tool, the application returns a standard `tool_result` containing `tool_reference` blocks, each naming a matching tool, for example `{"type": "tool_reference", "tool_name": "update_eta"}`. The API expands these into full definitions just as it does for built-in search. Each referenced tool needs a definition in the top-level `tools` parameter, normally with `defer_loading: true`.